Before relying on a market size figure, a user should compare the bottom-up calculations behind it with what analyst reports say. Deciding what the numbers mean is the user's job, while finding and surfacing the data is Claude's. This cross-check is called triangulating estimates, and it is recommended for market sizing analyses produced in Claude Cowork, the workspace in Claude.